A QA engineer looks after a test suite for several Model Context Protocol (MCP) integrations. She has heard that the handling of bad tool input was revised and fears she must throw out her parsers for failed responses and learn a new error format.

MCP proposal SEP-1303 (created 2025-08-05, status Final) keeps every existing error type and format. Protocol Errors remain standard JSON-RPC errors, used for issues like unknown tools and server errors. Tool Execution Errors remain tool results with `isError: true`, covering API failures, business logic errors and input validation errors. What moves is the category: argument validation failures belong with Tool Execution Errors. The SEP describes this as improving behavior without breaking existing implementations.

Her parsers still fit both shapes; a test for rejected arguments on an updated server should expect `isError: true`. For anything changed since finalization, the current MCP specification is authoritative.